**Claude Haiku 5.5 model IDs**

Three different strings identify Claude Haiku 5.5, and each one belongs to specific platforms:

| Model ID | Platforms |
| :--- | :--- |
| `claude-haiku-5-5` | Claude API, Microsoft Foundry, Claude Platform on AWS, Claude Models on Google Cloud (Google managed and Anthropic managed) |
| `anthropic.claude-haiku-5-5` | Amazon Bedrock |
| `global.anthropic.claude-haiku-5-5` | Amazon Bedrock (bedrock-runtime) |

Only the two Amazon Bedrock entries carry a prefix. Claude Platform on AWS, although it is also an AWS offering, uses the unprefixed form.